**Q: My understanding is that the litigation-legal plugin lets me mark a matter as more sensitive than the norm and write down who may see it. Is that right?**

Yes. The `matter-workspace` skill in Anthropic's litigation-legal plugin records one of three confidentiality levels per matter: standard, heightened or clean-team. Heightened prompts extra care in cross-matter settings, meaning situations where a skill could read across matter folders. The matter's `matter.md` file has a section for the details:

```markdown
## Notes on confidentiality

[If heightened or clean-team, describe why. Who may see matter files. Whether cross-matter context is permissible even if globally on.]
```

For a heightened or clean-team matter, that section holds the reason for the level, the people allowed to see the files, and whether cross-matter context is acceptable even when it is switched on globally.